Membership in the technical governance of the Model Context Protocol (MCP) project is for individuals, not companies. MCP reserves no seats for specific companies, and a membership is associated with the person rather than with the company that employs that person. Every MCP maintainer is also expected to have a strong bias towards MCP's design philosophy.